**Q: Our agent changes effort from message to message on Claude Sonnet 5.5. Can it keep doing that with thinking turned off?**

No. Claude Sonnet 5.5 rejects `thinking: {type: "disabled"}` with a 400 that starts `To turn thinking off on this model, send "thinking": {"type": "between_tools"}`, and that mode excludes per-message effort changes. It has two more conditions: `thinking` carries no other field, and effort stays at `high` or below, since `xhigh` and `max` return a 400.

```json
{
  "thinking": {"type": "between_tools"},
  "output_config": {"effort": "high"}
}
```

Your alternative is to leave thinking on and run at a lower effort. Send `between_tools` only to Claude Sonnet 5.5, because every other model returns a 400 for it.